A developer at a property management company runs a tenant-question agent on Sonnet 5.5 and is tempted to turn its reasoning depth all the way down to save time. The setting in question is effort on the Claude API, and accuracy needs checking first. The Claude latency optimization cookbook (November 2, 2026) tested Sonnet 5.5 at each effort in four loop variants: plain, prefetch, bigger pages, and both. At low effort it missed the 95% accuracy bar in all four, scoring 93.8–94.9%. At high effort it cleared the bar in all four, with 97.5–98.1%. Medium effort was mixed: it passed with prefetch alone (97.1%) or bigger pages alone (95.9%), and fell short with neither (94.8%) or both (94.7%). On that eval, high was the one Sonnet 5.5 effort that passed regardless of the loop, so the developer should test effort and loop changes together.